Each time a partner swaps its authorization server, Noor has to obtain fresh credentials for her MCP (Model Context Protocol) client. She wants an identity for her client that survives such moves.

Client ID Metadata Documents provide one. The client ID is a self-hosted HTTPS URL pointing to a JSON document of client metadata, and the authorization server resolves that URL on demand. Under the MCP specification, version `2026-07-28`, such IDs are portable across authorization servers, so no re-registration is needed when the authorization server changes. Pre-registered credentials and persisted Dynamic Client Registration credentials, by contrast, are tied to the server that issued them.

Noor hosts a document whose `client_id` exactly matches its URL, with `client_name` and `redirect_uris` included. Her client SHOULD still check that an authorization server's metadata contains `"client_id_metadata_document_supported": true`, because that property is how a server advertises support.